An IT generalist at a logistics company is setting up a shared app connection in Claude and has to answer one question first: who vouches for each employee when Claude connects to the app, the company's login system or Claude itself?

Enterprise-managed auth, available on Claude's Team and Enterprise plans, calls this the identity source. Each connector uses one of two. With IdP-managed, the organization's identity provider (IdP) signs the user into the connector, which relies on single sign-on (SSO) being enabled on Claude and on the connector. With Claude-issued, which is in beta, Claude tells the connector which user signed into Claude, and no identity provider or SSO is needed. She picks the source on the Connect step, reached through Organization settings > Connectors, the connector's Configuration tab, and "Set up" next to Managed authorization.